**Tool set of the Cost Optimization claims agent**

The claims-adjuster agent in the Claude Cookbook's "Cost Optimization on the Claude API" guide has 12 tools in two groups. Eight are investigation actions: `get_claim`, `get_policy`, `get_customer_history`, `lookup_repair_estimate`, `check_fraud_signals`, `get_damage_photos`, `calculate_payout` and `request_docs`. The other four are terminal verdict tools, which record a decision and conclude the adjudication: `approve_claim`, `deny_claim`, `route_to_supervisor` and `refer_to_siu`. The agent works for Acme Insurance, a fictional auto-insurance company, on synthetic data.